**Workers behind a router that blocks incoming traffic**

A seafood distributor runs a catch-logging agent, and its workers sit in dockside offices whose routers refuse incoming connections. The developer expects to forward ports so that the server can push jobs, and perhaps to leave an opening for Anthropic support.

Neither opening is needed with self-hosted Claude Managed Agents. Workers are the programs that take work from the server and run the agent's shell and file tools in sandboxes. They connect to the server, as your applications do, and the server never connects to a worker. The dockside machines only need a route to the server.

Anthropic has no remote access to the server or its log. It also issues none of the credentials that the server accepts and holds none of them. The distributor's own staff read the log, which the server writes to standard error.